**Q: For the formula injection defense in the claude-for-legal entity-compliance skill, I assume Claude's own headers and calculated values are exempt and only outside text gets escaped. True?**

A: True. The entity-compliance skill in Anthropic's corporate-legal plugin applies the defense to every cell holding text from a document, a tool result or a user paste. Column headers that Claude controls and computed values that Claude produces are considered safe.

The defense is to prefix the cell with a single quote:

```
'=SUM(A1:A10)
```

That cell is displayed as the text `=SUM(A1:A10)` and is not executed. CSV output needs a second step as well: embedded commas, double quotes and newlines are escaped with RFC 4180 quoting.